One of twelve agents at a media company is sending odd requests, and the on-call engineer can't work out which, because all twelve use the same API key. Shutting off the culprit would mean changing the key for every one of them.

Anthropic's announcement of Workload Authorization Grant (WAG), dated December 8, 2026, names three problems that arise when credentials aren't tied to a single agent:

- Systems can't tell which agent is calling.
- Agents often get more access than they need.
- Cutting off one agent means replacing the key for all of them.

The engineer is facing the first and third. WAG, an open standard built on OAuth, addresses these problems by giving each agent its own short-lived credential, with no shared keys and access scoped to the agent's permissions.